**Computing tool acceptance rate from Claude Code analytics**

*How do I get the percentage of Claude Code's edits that developers kept? The Claude Code Analytics API gives me counts like this:*

```json
"edit_tool": {
  "accepted": 45,
  "rejected": 5
}
```

Calculate it for each tool type as `accepted / (accepted + rejected)`. The two counts are the numbers of that tool's proposals that the user accepted and rejected. With your values, 45 / (45 + 5) gives an acceptance rate of 90 percent for the Edit tool.

Apply the same formula separately to the other entries under `tool_actions`: `multi_edit_tool`, `write_tool`, and `notebook_edit_tool`. Since one user can have several records for a day, add up their counts first if you want that user's daily rate.